A shell script at a telecom company uses cURL to fetch monthly Claude spend per claude.ai project. As the number of projects grew, some began to go missing from the export, since the script sends one request and stops.

Cost reports by project and project tag in the Usage and Cost Analytics API, a beta feature for Claude Enterprise organizations (header `analytics-usage-cost-2026-08-24`), are returned in pages. With cURL, the caller requests each page. The script sends the same request again with `page` set to the response's `next_page` value, and repeats until `has_more` is `false`.

The SDK and the `ant` CLI request every page automatically. In the Python SDK, a plain loop covers all rows:

```python
client = anthropic.Anthropic()

rows = client.beta.organization.analytics.cost.list(
    starting_at="2026-11-01T00:00:00Z",
    ending_at="2026-12-01T00:00:00Z",
    group_by=["claude_project_id", "tags.claude_project[cost_code]"],
    limit=1000,
)

for row in rows:
    print(row.group.claude_project_id, row.cost.amount)
```